An issue-triage bot starts answering immediately while its MCP servers finish connecting in the background. The first request lists four tools, the second lists nine, and the model's earlier reasoning no longer verifies.

Preserved thinking on the Claude API binds each `thinking` block to the conversation before it, `tools` included, and a prefix check compares that record on replay. Adding or removing a tool after the first request produces `tool_set_changed`, kind `tools_changed`. A plugin or MCP server connecting late, a provider disconnecting and a permission changing are all typical triggers. The `prefix_diff.py` script shows it as `tools: X added` or `removed`.

The baseline fix is to declare the full set at the start of the conversation, which here means having all nine definitions in the first request. Unavoidable later changes use `tool_addition` (with `defer_loading: true`) or `tool_removal` blocks.